A consultant sharing an Anthropic workspace with colleagues tries to set up a Slack bot, and the setup command fails with a 409 on the environment. In the Slack × Claude Managed Agents bridge from Anthropic's claude-quickstarts repository, this means `quickstart-slack-assistant-env` already exists there, since environment names are unique per workspace. Usually an earlier run of the quickstart's old `agents/setup.sh` created it. The environment is created first, so his agent wasn't created either, and `ant apply` can't adopt an existing resource.

He has two options. To get a new environment, he changes `name` in `environments/slack-assistant.yaml` and reruns `ant apply agents environments`. To reuse the existing one, he deletes `environments/slack-assistant.yaml`, sets the existing environment's ID as `CLAUDE_ENVIRONMENT_ID` in `.env`, and runs `ant apply agents`.